`CLAUDE_CODE_CONFIG_LOCK_WAIT_MS` is an environment variable that sets, in milliseconds, how long Claude Code commands such as `claude mcp add` and `claude mcp remove` wait for the lock on `~/.claude.json`. Without it, they wait about 10 to 20 seconds and then give up without writing. If other Claude Code processes are holding the file, rerun the command with a longer wait; `60000` allows up to a minute:

```bash
CLAUDE_CODE_CONFIG_LOCK_WAIT_MS=60000 claude mcp remove example
```

Claude Code didn't read this variable before v2.1.318.